**`OTEL_LOGS_EXPORTER`, `inference.headers` and trace export under 0.20.0**

`OTEL_LOGS_EXPORTER`, `inference.headers` and exported traces are three signs that a self-hosted Claude Managed Agents deployment should review its headers and telemetry when moving to 0.20.0. Using any one of them is enough reason for the review. Without it, the server might not start, it might export its log, or its MCP (Model Context Protocol) and model calls might be rejected.